When a user sends a message to a Zoom chatbot, the bot's webhook handler is told through an event, and the same event type arrives when the user triggers a command. The Zoom plugin for Claude, a partner-built plugin in Anthropic's knowledge-work-plugins repository, identifies this Zoom Chatbot API event in its Team Chat webhook events reference as `bot_notification`.